When one configuration option's value overwrites another's, all subsequent reads of the overwritten option get the new value, and no marker shows that it was changed. For that reason this kind of write is singled out as a frequent way for two options to become connected in code. The configuration interaction audit, stage 3 of the attack-surface-analysis skill in the Claude Security plugin for Claude Code, names it a normalization write and counts it as a connection when mapping how options interact.